**Q: Claude used to open websites in a pane during my Cowork sessions and now it doesn't. Could that be an organization setting, and could our admin check?**

It could be. That pane is Cowork's in-app browser, which lets Claude open and use websites in a browser pane during members' Cowork sessions. It can be enabled or disabled for the whole organization, and when it is disabled, Claude can no longer open or use websites in a browser pane in those sessions. Someone with access to the Claude API's compliance activities feed (`GET /v1/compliance/activities`) can look for the change. Turning the browser off is recorded as `org_cowork_browser_pane_disabled`, and turning it on is recorded as `org_cowork_browser_pane_enabled`.